**Reading a single review notice from Anthropic**

To fetch one specific message that Anthropic sent your organization about its review cases, you need the ID of that message and a GET request to the Claude API. Put the ID, which looks like `rvn_...`, in place of `{notice_id}` in `/v1/compliance/review/notices/{notice_id}`. Each request reads exactly one notice. This operation belongs to the beta Compliance endpoints for review notices, and its name is Get Review Notice.